Pattern tiles can be put together from explicit parts, namely shapes, repetitions, layout and palette, with no generative media model involved in composing them. One plugin in the Claude plugin marketplace is described as working this way. Although its name is Image Generator, the MegaScenes plugin composes modular pattern tiles without such a model, according to its marketplace listing on claude.com.